Marcus, an organization owner in Claude for Government, switched Claude Code on for his web developers' directory group, yet the developers still don't have it. Months earlier he had saved Claude Code as off for the whole organization.

That saved off is the cause. Claude Code is a product switch, a setting that turns a whole product on or off, and it stays off until a level turns it on. An off saved at the tenant or the organization takes priority over a group's on.

To give Claude Code to one group, leave it unset for the tenant and the organization, and turn it on for the group only. Marcus expands the setting on the organization's Config page, selects **Reset to default**, and saves. Had the off been saved at the tenant, it would need resetting on the tenant Config page.